**Q: `CLAUDE_CODE_DISABLE_1M_CONTEXT` only affects a fixed list of models, right?**

That was the earlier behavior, and Claude Code 2.1.223 changed it. From that version, `CLAUDE_CODE_DISABLE_1M_CONTEXT` holds every Claude model with a native 1M context window to 200K, whether or not the model appeared on the old fixed list. The mechanism is auto-compaction, which Claude Code uses to keep the session within the 200K limit. Because the limit depends on auto-compaction, the same release added a check at launch: a startup warning appears when auto-compaction isn't holding the session to 200K.